A logistics company deploys its Claude Enterprise MCP tunnel through Argo CD so that Claude can reach an internal shipment tracker. The sync stopped at the setup stage, and the platform engineer wants a clean retry.

The setup Job's log holds the cause, so the engineer reads it and corrects that error first, using the matching fix for setup errors:

```bash
kubectl -n mcp-tunnel logs job/mcp-tunnel-setup
```

Next, the failed sync has to be cleared. This command deletes the setup Job and the other objects that the sync left behind. The Job's log goes with it, so it should be read beforehand.

```bash
kubectl delete job,sa,role,rolebinding,netpol -n mcp-tunnel \
  --field-selector metadata.name=mcp-tunnel-setup
```

After the cleanup, the engineer starts a new sync. An install that uses another install name puts that name in place of `mcp-tunnel` in these commands.